Kwame maintains a script that summarizes meeting packets for a school board. It grabs the first item of Claude's reply and prints it, and a reviewer points out that the first item may not be the summary at all. The reviewer is right. A Claude API response holds a list of blocks in `response.content`, and that list can start with a thinking block, so `content[0]` is not a dependable place to find the answer. The Claude Cookbook PDF notebook, which uses the Anthropic Python SDK with `claude-sonnet-5-5`, selects the text block by its type instead:

```python
MODEL_NAME = "claude-sonnet-5-5"

def get_completion(client, messages):
    response = client.messages.create(model=MODEL_NAME, max_tokens=4096, messages=messages)
    return next(block.text for block in response.content if block.type == "text")
```

This expression passes over any block that is not text and returns the `text` of the first one whose `type` is `"text"`.